Getting VideoDB ready in a project involves three pieces: its SDK, an API key and the hosted MCP (Model Context Protocol) server. The VideoDB plugin listed in the Claude marketplace handles all three with a single command and finishes by verifying the connection. That command appears in the plugin's listing as `/setup`.